While sketching a diagram for a new internal app, a systems architect stops at one box. Where does the AI model sit relative to the data platform her company already uses?

For Snowflake customers, Anthropic's case study gives the placement: Claude runs inside Snowflake's security perimeter. The stated consequence is that customers can build and deploy AI applications while keeping their data governed. The case study says security played a crucial role in Snowflake's decision to choose Claude, and it explains why the two companies aligned: Snowflake prioritizes security and privacy, and Anthropic is dedicated to building secure and reliable AI. By its account, combining Snowflake's secure, governed data access with Anthropic's commitment to AI safety lets customers use AI with privacy and security control. On her diagram, Claude belongs inside the Snowflake boundary.